**Host context fields: `theme`, `styles.variables` and display modes**

`theme`, `styles.variables`, `displayMode` and `availableDisplayModes` are fields of the host context that `@modelcontextprotocol/ext-apps` gives an MCP app widget through `app.getHostContext()` and `app.onhostcontextchanged`. `theme` is `"light"` or `"dark"`. `styles.variables` holds the host's CSS tokens, which are passed to `applyHostStyleVariables()` so colors and fonts match the host chrome. `displayMode` is the current mode, and `availableDisplayModes` lists which `requestDisplayMode` targets are valid. Anthropic's `build-mcp-app` skill lists these fields in its messaging reference.